After reading about a Claude capability that hasn't reached general release, the developer of a piano practice coach wants to test it from Java. Browsing `client.messages()` leaves it unclear how to opt in.

Such capabilities are beta features of the Claude API, offered ahead of general release so that new functionality can be tested and early feedback gathered. The Anthropic Java SDK exposes most of them through the client's `beta()` method. Opting in to a particular feature is a second step: add that feature's beta header with `.addBeta()` while building the message parameters. Here is the pattern, using the context editing header:

```java
BetaMessage message = client.beta().messages().create(
    MessageCreateParams.builder()
        .model(Model.CLAUDE_OPUS_5_6)
        .maxTokens(1024L)
        .addBeta(AnthropicBeta.CONTEXT_MANAGEMENT_2025_06_27)
        .addUserMessage("Suggest a warm-up scale")
        .build());
```

`MessageCreateParams` here comes from `com.anthropic.models.beta.messages`. The Features overview lists the availability of each Claude capability and tool.